**I've run email lists for years and drafting copy is the easy part. What does Poptin's Claude plugin offer for targeting and for figuring out what actually works?**

The Claude marketplace listing for "Email Marketing & Pop Ups - Poptin" names four capabilities in that area. For targeting, you can build audience segments based on subscriber activity. For measurement, you can compare popup conversion rates by device, and you can see which campaigns get the most clicks. The listing suggests using those click insights to plan your next offer. On the control side, you can pause or resume popups and forms that already exist. As an example, you might compare a popup's conversion rates across devices and then decide to pause it from Claude.